**Code review: benchmark of an orchestrator team against a solo agent**

This change compares a Claude Managed Agents team (beta, Python SDK; `claude-fable-5-1` orchestrator, `claude-sonnet-5-5` workers) with one frontier agent. The solo agent's prompt and the report line are:

```python
system="You research hard web questions. Use web_search and web_fetch."
...
print(f"solo / split cost ratio: {solo_cost / split_cost:.1f}x")
```

**Comment 1, blocking.** The solo prompt sets no verification standard. The Claude Cookbook orchestrator-pattern authors saw a solo frontier agent, left to its own judgment, use one source per fact and undercut the team on price, which measures a lower-rigor product. Hold the standard fixed, for example: "For EVERY fact you report, verify it from at least two independent fetches." On the authors' matched runs, made before the notebook moved to the `multiagent_20261001` type, both arms did almost the same reading. The team ran twenty lookups in parallel worker threads at the cheap rate, and the solo agent ran them serially in one frontier-priced context.

**Comment 2.** Keep the ratio, and add the counterfactual that isolates the rate split:

```python
frontier_team_cost = sum(counterfactual_cost(t.usage, ORCHESTRATOR_MODEL) for t in split_threads)
```

`split_threads` holds the team session's threads. `counterfactual_cost` is a helper you write that multiplies a thread's input, output, cache-write and cache-read token counts by the named model's rates.

**Comment 3.** The standard checks facts but not the question's premise. On one of the authors' runs, both arms verified all twenty facts against nps.gov, yet both drew up the list of parks from model memory. Kings Canyon took the #10 slot that belongs to Great Smoky Mountains. Where the premise matters, add one delegation so that a worker verifies it.